**Web searches that ignore the agent's tool settings**

Sandbox code in Claude Managed Agents (beta) can, under one setup, run web search and web fetch or start and delete sessions with no approval, tool setting or budget applying. It does so through direct calls to the Claude API, limited only by what its credential permits. A `limited` environment blocks such calls unless `allowed_hosts` makes `api.anthropic.com` reachable. The setup to avoid is giving the agent a Claude API key or Claude API access token, whether or not it is stored in a vault.